An engineer who takes over a Claude API integration with prioritized capacity needs four facts to understand what the organization holds: the per-minute allowance of input tokens, the per-minute allowance of output tokens, the length of the term, and the exact model version. Together, those four items make up a Priority Tier commitment. Service tiers are legacy and new commitments cannot be purchased, but an organization that already has one keeps access to Priority Tier, where requests are prioritized over all other requests, until its contract ends.